Marcus reports monthly on how long employees wait for a connector, and he has been estimating dates from chat threads.

A Connector Request, the object that Approve Connector Request returns in the Claude Admin API, carries RFC 3339 timestamps for this. `created_at` is when the earliest of its current requesters asked, and `latest_requested_at` is when a member most recently asked. `resolved_at` is when the decision that `status` reports was made, and it is null while `pending`.

To group people answered together, he uses `resolution_id`, prefixed `rsln_`. It identifies that decision and is the same on every requester the decision answered. It is null while `pending`, or when the decision was made before decisions had identifiers, so a null there does not always mean undecided.

The beta Connectors API is for Claude Enterprise organizations, excluding Claude Platform (Claude Console) organizations and those with HIPAA readiness enabled.